A Security posture attestation is saved against a check result or a control's value at that time. If the result or the current value later differs, which can occur with every setting untouched (for example, when Anthropic rewords the value), the Activity Feed of Anthropic's Compliance API can report the automatic ending as `lapsed`. Counting these activities gives an incomplete picture, because not every change that could end an attestation gets one, and attestations of manual controls never do.